An MCP tunnel belongs to the product you set it up for, either Claude Platform (research preview) or Claude Enterprise (available). It gives Claude a path to a private Model Context Protocol (MCP) server, and you choose the product by where the server will be used. To use the same server in both products, get access in each one and set up a tunnel for each.